**Q: Since Anthropic-hosted Foundry deployments get every web fetch version, I figure they also get it in Managed Agents. Right?**

Don't count on that. For Microsoft Foundry, the availability of Claude's web fetch tool is listed only for the Messages API, with all models. This holds for deployments hosted on Anthropic and for those hosted on Azure, and Managed Agents is not listed for either.

The hosting choice changes the versions you get within the Messages API: Anthropic-hosted deployments support all of them, and Azure-hosted deployments support only `web_fetch_20250910`. On Foundry, plan to add a `web_fetch` tool to the `tools` of a Messages API request. Web fetch through Managed Agents is available on the Claude API, Claude Platform on AWS, and Claude Models on Google Cloud (Anthropic managed).